**What Claude Code's idle timeout does not limit**

The idle timeout in Claude Code puts no cap on an MCP tool's total running time. It limits only the stretch a tool can go without sending a progress update, a short message on how far along the work is. Take `install_on_tablets`, a tool on a server that Claude Code reaches at a URL over HTTP, where the default idle timeout is five minutes. The tool runs for 12 minutes without timing out, because it sends a progress update about once a minute. The Claude app, by contrast, does limit total call time.